**Troubleshooting: "I can't find a system card for my Claude model"**

System cards are the documents in which Anthropic describes Claude models in detail. When a search for one model's card seems to fail, the model is sometimes documented under a combined title.

*Symptom: no card is named only for Claude Mythos 5.2, 5.1 or 5.*
Each of these shares a card with the Claude Fable model that has the same version number. Claude Mythos 5.2 is covered alongside Claude Fable 5.2 at https://www.anthropic.com/document/claude-fable-5-2-mythos-5-2-system-card. The 5.1 pair is at https://www.anthropic.com/claude-fable-5-1-mythos-5-1-system-card, and the version 5 pair is at https://www.anthropic.com/claude-fable-5-mythos-5-system-card.

*Symptom: you looked for Claude Mythos Preview among the Fable and Mythos pairs.*
This model has a card to itself. Open https://www.anthropic.com/claude-mythos-preview-system-card.

*Symptom: no card is named only for Claude Haiku 3.5.*
Look for the Claude Haiku 3.5 and Sonnet 3.5 System Card. It covers both models and is a PDF hosted on www-cdn.anthropic.com, at https://www-cdn.anthropic.com/c7822cdc35ad788ec87e14b3a9d45010f1f86c38.pdf.

*Symptom: none of these cases match.*
Go to the Model cards page in the Claude Platform documentation, https://platform.claude.com/docs/en/resources/overview, and scan the titles. That page gathers the links to system cards and model cards for models from Claude 2 to Claude Opus 5.6 and Claude Sonnet 5.6.